**Recreation from the file: how a store deletion is undone**

Recreation is what the worker does when a memory was deleted in a `read_write` memory store while a Claude Managed Agents self-hosted sandbox (beta) changed its file for that memory since the previous sync. At the next sync the worker creates the memory again, using the sandbox's file as the content. The deletion in the store is thereby undone. Among the three conflict cases, this is the one in which the agent's change is kept.